**Staying on your current version when changing channels**

When you change Claude Code's auto-update channel from `"latest"` to `"stable"` in `/config`, you are asked to allow a downgrade or remain on the version you have. Choosing to remain makes Claude Code record a floor for background auto-updates and `claude update`, and the key it writes is `minimumVersion`. That entry lasts until it is changed or cleared: picking `"latest"` again in `/config` causes Claude Code to remove it for you.